**Q: What should I have figured out before starting with `build-mcp-server`?**

Have answers ready for the five questions in Phase 1 of the skill, which is part of Anthropic's mcp-server-dev plugin for building Model Context Protocol (MCP) servers:

1. What does the server connect to?
2. Who will use it?
3. How many distinct actions does it expose?
4. Does a tool need mid-call user input or rich display?
5. What auth does the upstream service use?

Claude is told to ask these together in one message and to adapt the wording to what you've already said. If your first message covers all five, Claude is to move directly to recommending a deployment model.